Imagine an agent on the Claude API whose tasks take just as long after a model swap, even though tokens now stream in more rapidly. Two things to check are the output tokens per task and the number of calls. If the new model writes several times as much, or needs extra calls to finish, its quicker pace can be used up by the added work. The principle at play is that a faster Claude model is not automatically a faster task.